Network egress allowlists, desktop extension allowlists and mount controls are the three security controls for hardening an enterprise deployment of Claude Cowork. They are configured in different places. Network egress allowlists are in the admin console under the organization's Capabilities settings. Desktop extension allowlists are also in the admin console, under the Connectors settings. Mount controls are set through the organization's MDM (mobile device management) tool.